@Claude settings inherit through three levels, according to the claude-tag-troubleshoot plugin: organization → workspace → channel. The organization is the first level in that chain, the workspace is the second and the channel is the last. @Claude is the agent that responds when tagged in a connected chat surface, and claude-tag-troubleshoot is the Claude Code plugin that explains this inheritance as part of the agent's configuration model.